Nine models on the Claude API have adaptive thinking always on, with no way to turn it off. Adaptive thinking means that the model determines when and how much to think. The models and their IDs are:

* Claude Fable 5.2: `claude-fable-5-2`
* Claude Fable 5.1: `claude-fable-5-1`
* Claude Fable 5: `claude-fable-5`
* Claude Mythos 5.2: `claude-mythos-5-2`
* Claude Mythos 5.1: `claude-mythos-5-1`
* Claude Mythos 5: `claude-mythos-5`
* Claude Opus 5.6: `claude-opus-5-6`
* Claude Opus 5.5: `claude-opus-5-5`
* Claude Sonnet 5.6: `claude-sonnet-5-6`